**We haven't moved off Claude Opus 4.6 and Sonnet 4.6. Are we locked out of compaction that preserves recent turns on the Claude API?**

Both models are supported. Keep-tail compaction, which summarizes older turns and sends the newest ones word for word after the summary, is in beta on the Claude API's Messages API with the header `compact-2026-09-04`. Eighteen models are covered there:

- Claude Fable 5.2, 5.1 and 5
- Claude Mythos 5.2, 5.1 and 5, plus Claude Mythos Preview
- Claude Opus 5.6, 5.5, 5, 4.8, 4.7 and 4.6
- Claude Sonnet 5.6, 5.5, 5 and 4.6
- Claude Haiku 5.5

That list is for the Claude API itself. Cloud platforms have their own lists, and some of them omit Opus 4.6 and Sonnet 4.6.